When a teammate can edit a hosted document while your agent is still discussing it, linking to that document is risky on Claude models with preserved thinking. The Claude API checks the downloaded bytes of URL files, and new content fails the prefix check, the test that history before a thinking block stayed the same, which can produce a 400 error. Settle this before the conversation begins. From the very first request, supply the document as base64 data or by `file_id`.